**Turn-scoped system messages on the Claude API (beta)**

A turn-scoped system message delivers a reminder to Claude for one turn. It is a `role: "system"` message that sets `clear_at: "next_user_message"`, and the request must include the beta header `mid-conversation-system-clear-at-2026-08-21`. In a tool loop it is placed after the user message that carries the `tool_result` blocks:

```json
{
  "role": "system",
  "clear_at": "next_user_message",
  "content": "Run the linter before you report that a task is done."
}
```